**Q: What is the Canopy app in Anthropic's re:Invent 2025 coding agent demo supposed to do, and does the plan say anything about how it should look?**

The Canopy build plan (prompts/canopy/BUILD_PLAN.md in the archived repository anthropics/riv2025-long-horizon-coding-agent-demo) describes a JIRA-like project management app with issues, sprints, Kanban boards, epics, dashboards and filtering. Users are meant to create projects, manage backlogs, plan sprints, track issues on Kanban boards, and see progress through dashboards and reports.

It does address appearance. The plan asks the coding agent for an interface that feels professional and polished, with "a distinctive forest-inspired color palette that avoids typical AI-generated aesthetics."